The owner of a small translation bureau wants Claude to help him read up on Lithuanian law, but he has two doubts. He fears that a connected tool might file or change something in his name, and he doesn't know whether he has to pay before trying it.

The listing for the Vasara plugin in the Claude marketplace settles both. Vasara, which searches Lithuanian and EU case law and legislation, is read-only: it "doesn't create, edit, or submit anything." He can use it to search and look things up, and any filing or submission remains something he does elsewhere. As for access, the plugin requires a Vasara account, and that account may be free or paid. He can therefore begin with a free account and add the plugin to Claude.